The developer of a real-estate listing tool built a small HTTP endpoint that waits to be called when an agent has news about a listing description it is writing. With the tool now on a self-hosted Claude Managed Agents server, the endpoint's log has stayed empty all week, and the developer has been checking firewall rules.

The firewall isn't the cause. That endpoint relies on webhook notifications, a feature of the hosted service, and a self-hosted Claude Managed Agents server sends no webhooks.

Two mechanisms replace them. To learn what a session is doing, the application follows that session on the event stream, which is the same on a self-hosted server as on the hosted service. To get work to the workers, the developer has them poll for work instead of waiting for a notification.